**Q: Our worst-case response times are what hurt us. Surely Haiku 5.5 is the safe pick, being the small, fast one?**

It can be slower than larger Claude models on the slowest tasks. Look at p90, the task time that 90% of tasks finish within. In a Claude Cookbook latency eval on the Claude API (November 2, 2026), Haiku 5.5 at high effort with adaptive thinking had a p90 of 15.7s. That was 3.9 seconds longer than Opus 5.5 at medium (11.8s) and 7.8 seconds longer than Sonnet 5.5 at low (7.9s).

Haiku 5.5 at high wrote 3,441 output tokens per task, against 856 for Opus 5.5 at medium. It did score 2.2 points higher than Sonnet 5.5 at low, 97.5% against 95.3%. Compare p90 on your own eval.